In code review for a bird identification chat built on Claude Haiku 4.5, a teammate flags that Claude's reasoning from every reply is sent back with the history. The teammate proposes a filter to keep long birding sessions from running out of room.

No filter is needed. Claude Haiku 4.5 is one of the models on which the Claude API strips previous thinking blocks, the reasoning Claude generates during a turn's output phase. In this text conversation, turn 1 takes in the system prompt and a user message, and produces thinking plus a text response. The input of turn 2 then holds the system prompt, the first message, the text response and the new message, with no thinking block.

The app can pass the blocks back unchanged. The API removes them itself, which preserves token capacity for the conversation's actual content.